One report can cover every child organization under a parent when Centralized Management is in use. It takes an API key created at the parent level with the `read:analytics` scope, and the call goes to the beta Usage and Cost Analytics API. An Admin API key is not an option for a Claude Enterprise parent: it has none and isn't shown in Claude Console. For such a parent, usage and cost data is reachable only with an Analytics API key.